Skill content is included in session transcripts from Anthropic's Compliance API, under different terms for each family. A remote transcript, covering a session in the cloud, shows skill content. A local transcript, covering a session on a user's machine, shows it when the client sends it as message content. In that local case, the skill content is not distinguished from other user text.